**How policy-monitor handles a conflict**

The `policy-monitor` skill in the `ai-governance-legal` plugin (anthropics/claude-for-legal) requires a resolution whenever a proposed AI practice contradicts the AI policy. In the "What conflicts" part of its direct query report, Claude is told to quote what the current policy says, describe what the practice does that conflicts, and state which of the two needs to change. Usually the practice adjusts to match the policy, or the policy is updated to a defensible new position. The skill's instruction is to "never silently accept both."